A Claude Code session can end up compacting at the size from the `--autocompact` flag, the `/autocompact` command or the `autoCompactWindow` setting, or at the default when all three are absent, even though `CLAUDE_CODE_AUTO_COMPACT_WINDOW` is defined. This happens when the variable's value is unusable, and the warning then includes the words `isn't a usable size, so Claude Code ignores it`. Replacing the value with a number like `200000` resolves it, and so does removing the variable.